An online retailer keeps its product catalog in an OpenSearch domain, and Daniel, who maintains search, hopes Claude can query it. He adds a Claude Tag custom connector with the **AWS SigV4** credential type and enters `my-domain.us-east-1.es.amazonaws.com`. The keys are correct, yet every request fails before reaching AWS.

Agent Proxy signs outbound requests for the connector and works out the service and region from the hostname. Three kinds of target are beyond it:

- A hostname with the region before the service name, which is how Daniel's OpenSearch domain endpoint is written
- An API Gateway custom domain
- A non-AWS API that uses Signature Version 4

Re-entering keys won't help in these cases, since the hostname itself can't be signed. API Gateway is still reachable through the host of an invoke URL, such as `abc123.execute-api.us-east-1.amazonaws.com`, because the region there is the last part before `amazonaws.com`.